Elena inherited a Dart inventory project with hundreds of tests. Her team has agreed to move its test assertions from the library they were written with to a different one, and rewriting each call by hand looks like tedious work.

Her existing tests use `expect` and similar functions from `package:matcher`, and the team's target is `package:checks`. The Dart and Flutter plugin for Claude has a skill for exactly this conversion, called dart-migrate-to-checks-package. It replaces uses of `expect` and similar `package:matcher` functions with their `package:checks` equivalents. The direction is given in the skill's name: it migrates from `package:matcher` to `package:checks`. Elena gets the skill by adding Dart and Flutter, the official Claude plugin for those technologies, from the Claude plugin marketplace, where it is listed among the included skills.